`advisor` is an off-by-default setting inside the `multiagent` block of a Claude Managed Agents (beta) agent. Once enabled, it names a model that the session's primary thread may consult during a turn for strategic guidance: planning an approach, getting past an obstacle, or checking work before it finishes. The enabled object takes `type` and `model` and no other field:

```json
"advisor": { "type": "enabled", "model": "claude-opus-5-6" }
```

Advisor models are not available on Amazon Bedrock.